**Do all Claude models know how much context they have left?**

*I assumed every recent Claude model watches its remaining window and paces itself. Can I count on that with Claude Opus 5.6?*

No. The feature is called context awareness, and just two models have it: Claude Sonnet 4.5 and Claude Haiku 4.5. Those models track their remaining context window, referred to as their "token budget," throughout a conversation, and they manage tasks against the space that is left. Claude Opus 5.6 is not among them, so don't design around context awareness for that model. If you are picking one of the two, note that Claude Sonnet 4.5 is retired on Anthropic-operated platforms, and partner-operated platforms set their own retirement schedules.